Dropping the `thinking-display-titles-2026-12-01` header and picking another `thinking.display` value is the remedy when a Claude 4.6 or earlier model, such as Claude Haiku 4.5 or Claude Opus 4.5, answers with a 400 error on Amazon Bedrock's `bedrock-runtime` endpoint. The rejection is possible rather than certain: those models might refuse the header there. The header belongs to thinking titles, the beta Messages API feature that streams status lines about Claude's work while it thinks.